A small team behind a machine-learning notebook assistant did not want to choose backup models by hand, so they let the Claude API pick one whenever a request is declined. They did this by setting server-side fallback to `"default"`. Some requests still return with `stop_reason` set to `refusal`.

Default routing can come up empty. Under the `"default"` setting, some refusal categories have no recommended model. For a refusal in such a category, the routing has no destination, and the refusal is returned to the caller.

To investigate, the team reads `stop_details.category` on the response to see which category is involved. If that category allows a retry, they send the request to another model from their own code. The server-side fallback troubleshooting guidance on Claude Platform gives the next step for this case.